**Choosing a Code Artifact endpoint in the Compliance API**

The Code section of Anthropic's Compliance API offers four endpoints, all under `/v1/compliance/apps/code/artifacts`. Their names are List Code Artifacts, Download Code Artifact Version Content, Download Code Artifact Content, and Delete Code Artifact. The questions below match a goal to one of them.

**Is the goal to see a set of Artifacts?** List Code Artifacts is the endpoint for that.

**Is the goal the content as it stands now?** Download Code Artifact Content serves it.

**Is a particular version wanted?** Use Download Code Artifact Version Content, which takes both an Artifact identifier and a version identifier:

```
GET /v1/compliance/apps/code/artifacts/{artifact_id}/versions/{version_id}
```

That one version's content is streamed as the response body. It comes in chunks, and no `Content-Length` header accompanies it.

**Does that version contain more than one file?** With `multi_file_format=zip` on the version download, its files are returned as a ZIP archive. Check `artifact_type` first, because the ZIP behavior does not apply to a version of a Claude Doc (`claude_docs`) or of a Claude Sheet (`claude_sheets`).

**Should the Artifact be removed?** Delete Code Artifact does this, permanently and for all versions:

```
DELETE /v1/compliance/apps/code/artifacts/{artifact_id}
```

Its 200 response marks the start of the process. In Anthropic's words, it means "the deletion is initiated and the Artifact is claimed; content removal completes asynchronously."